**Scope of a `!` negation across Claude Code settings sources**

A `!` negation is a Claude Code deny or ask pattern, starting with `!`, that carves matching paths out of earlier rules. Its reach ends at the source that defines it. For example:

```text
Managed settings, deny:   Read(./.env)
Project settings, deny:   Read(!.env)
```

The project entry doesn't cancel the managed one, so `.env` remains denied. The result is the same if `Read(!.env)` is passed through `--disallowedTools`, or if the `Read(./.env)` deny comes from any other settings file.